Jamal works at a company on Claude Enterprise. One of his prompts in Claude Code came back as an `API Error:` line with a refusal written by his own organization. He has a fallback model configured and wondered why it did not take over.

His administrators set up a policy check using Inference hooks, a Claude Enterprise feature, and that check denied the request. The error line carries the denial message and closes with the instructions the administrators configured; by default it tells the user to contact them.

Since the denial concerns what the request contains and not which model handles it, Claude Code sends it neither to the same model again nor to a fallback. Before v2.1.239, it could re-send a denied request, non-streaming or on a configured fallback model, before displaying the denial. Jamal should follow the instructions at the end of the message.